A machine learning researcher, Dele, wants Claude's sessions to request predictions from a model that her lab hosts on Google Cloud. Her first instinct is to grant `roles/aiplatform.user`, the role she normally hands to colleagues.

Her lab routes those calls through Claude Code's self-hosted Agent Proxy, which adds tokens created as its own Google Cloud identity to sessions' requests. Whatever that identity can do, sessions can attempt. The role `roles/aiplatform.user` is too wide here, because it can also run training jobs.

For model calls, Dele instead creates a custom role with the `aiplatform.endpoints.predict` permission and grants it to the proxy's service account. This holds for model calls in any project, including one that is separate from the project where the proxy runs.